A QA lead, Rafael, has a fix ready to go out through CodePush on the Bitrise platform. He needs somewhere to upload it, and afterwards he wants to see its state, adjust it if necessary and look at the numbers, preferably by asking an AI assistant.

Among the tools listed for the Bitrise MCP plugin in the Claude marketplace, seven concern CodePush updates and metrics. The upload step corresponds to `codepush_generate_update_upload_url`. Three tools cover reading: `codepush_get_update`, `codepush_get_update_status` and `codepush_list_updates`. To alter an update there is `codepush_patch_update`, and to remove one there is `codepush_delete_update`. The numbers Rafael wants match `codepush_get_metrics`. These update tools are named separately from the plugin's CodePush deployment tools, such as `codepush_create_deployment`, so the word "update" or "deployment" at the end of a name shows which object it concerns.